Two steps in an MCP tunnel on Claude Platform (research preview) each call for a credential at runtime. The cloudflared connector must authenticate when it dials out of your network, and for that it uses the tunnel token. The proxy must present a certificate in inner TLS, its handshake with Anthropic's back end, and for that it uses a server certificate signed by a CA registered on the tunnel. Delivering these two credentials is called credential provisioning, whose modes are programmatic access and manual.